Whether a system message sent mid-conversation to Claude Fable 5.2 needs a beta depends on what it contains. Ordinary text that updates Claude's instructions needs none on the Claude API. A reminder meant to clear at the next user message relies on `clear_at`, which sits behind `mid-conversation-system-clear-at-2026-08-21`. Announcing a new tool or withdrawing one relies on a `tool_addition` or `tool_removal` block, both behind `mid-conversation-tool-changes-2026-07-01`. Everything short of those features is a plain `role: "system"` message.